A sports-statistics company has one Google Cloud project with two workspaces, one for an internal reporting agent and one for an agent that runs code submitted by fans. The developer expects the fan-facing worker to be confined to its own workspace.

On Claude Models on Google Cloud (Anthropic managed), that expectation fails. A self-hosted worker for Claude Managed Agents (beta on this platform) authenticates with the cloud platform's credentials instead of the environment service key, `ANTHROPIC_ENVIRONMENT_KEY`. That key is scoped to a single environment's work queue. The worker's IAM role is broader: it applies to every workspace in the Google Cloud project. Splitting a project into workspaces puts no limit on what the worker can reach, so the fan-facing worker's role also covers the reporting workspace.

To separate the two, the company should give the untrusted workload its own Google Cloud project.